`--max-findings default` ends the reuse of a findings limit in Claude Code's `/code-review` command. After you type a value such as `--max-findings 10` or `--max-findings all`, later reviews keep using that value until you pass `default`. A value given in a non-interactive `-p` run is the exception, since Claude Code doesn't remember it. The flag, in all three forms, requires Claude Code v2.1.288 or later.

```text
/code-review --max-findings default
```